How does an agent get ready-made abilities without someone defining each one by hand? That was Noor's question while she planned a helper that merges bus timetable files for a regional transit app.

Claude Managed Agents (beta, sent with the header `anthropic-beta: managed-agents-2026-04-01`) has a built-in agent toolset. Noor adds it with a single entry in the `tools` array of `POST /v1/agents`, and the entry's `type` is `agent_toolset_20260401`. Two further fields shape it: `default_config`, an object of default settings for the toolset's tools, and `configs`, an array of settings for individual tools.

```json
"tools": [
  {
    "type": "agent_toolset_20260401",
    "default_config": { "enabled": true, "permission_policy": { "type": "auto" } },
    "configs": [
      { "name": "web_fetch", "enabled": false },
      { "name": "web_search", "enabled": false }
    ]
  }
]
```

Her timetables need nothing from the web, so both web tools stay off. With the `auto` permission policy a call can pause for approval; an unwatched run should get `deny`, and `allow` is never the answer to every paused call.